A junior M&A associate, seconded to a client, must sort two hundred acquired contracts by whether they can move to the buyer freely. She wants one consistent set of labels.

The integration-management skill in Anthropic's claude-for-legal corporate-legal plugin assigns every contract one of five assignment mechanisms, and these feed its priority tiers:

- `consent-required`: an explicit clause prohibits assignment without the counterparty's consent. Tier 1 or 2.
- `coc-provision`: a change of control clause gives the counterparty a termination or consent right triggered by the deal. Tier 3.
- `auto-assign`: there is no restriction, or assignment to affiliates or successors is explicitly permitted. Tier 4.
- `silent`: the contract has no assignment clause. Tier 2.
- `not_reviewed`: the clause could not be read or located. The contract is flagged for manual review.

She gets these classifications by running the skill with `--contracts`.